The quick summary box sits near the top of page 1 in the earnings-analysis skill's report template, in Anthropic's anthropics/financial-services repository. It labels the quarter BEAT, INLINE or MISS. For revenue and adjusted EPS (earnings per share) it shows the reported figure, the estimate and the variance in dollars and percent. Three one-sentence key takeaways follow, each marked with ■.

```
Q[X] [YEAR] RESULTS: [BEAT / INLINE / MISS]

                Reported    Est      Variance
Revenue         $X,XXX      $X,XXX   +$XXX (+X%)
EPS (Adj)       $X.XX       $X.XX    +$X.XX (+X%)
```